By the time a final confirmation run reveals that a Claude configuration passed its eval by luck, a cost search has already discarded the alternatives, the real winner among them. Luck of that size has been measured: an unchanged configuration drew 11 of 20 on one run and 6 of 20 later. So when a model tier and effort level clears the required score by less than run-to-run noise, it is run again before its cost becomes the bar, c*. The model × effort walk states this as promotion needing n >= 2 near the floor.